**Q: Our org's spend limit is gone. Any record of that?**

Look for `platform_spend_limit_deleted` in the Claude Compliance API activity feed. That activity records that an org-level spend limit was removed. You can narrow the feed to it with the `activity_types[]` query parameter:

```http
GET /v1/compliance/activities?activity_types[]=platform_spend_limit_deleted
```

Each result includes an `actor`, plus optional fields such as `created_at`, `request_source` (`"console"`, `"admin_api"` or `"unspecified"`), `spend_limit_id` (the UUID of the deleted limit) and `tagged_spend_limit_id`. A page can hold fewer than `limit` activities while `has_more` is `true`, so keep paging until `has_more` is `false` before you conclude that no deletion was logged.